# A conversation about version numbers and advisor tool pairings

Two engineers were planning an agent on the Claude API with the advisor tool (type `advisor_20260301`, in beta), which lets an executor model doing the work consult an advisor model for a plan or a course correction.

**Priya:** Our executor is moving to Claude Opus 5.6. I assume `claude-opus-5` has to go as the advisor, since 5 is lower than 5.6.

**Tom:** It can stay. Opus 5 is a valid advisor for an Opus 5.6 executor. It has the same reach as `claude-opus-5-6`, `claude-opus-5-5`, `claude-mythos-5` and `claude-fable-5`: every listed executor apart from Fable 5.1, Mythos 5.1, Fable 5.2 and Mythos 5.2.

**Priya:** Doesn't the advisor need to be at least as capable as the executor?

**Tom:** In general, yes, and also at least as capable as Claude Sonnet 4.6. That rule is a guide. The executor's own list of supported advisors gives the exact answer, and comparing version numbers doesn't replace looking it up.

**Priya:** Suppose we later run Fable 5.1 as the executor.

**Tom:** Then those five advisors drop out. `claude-mythos-5-1` and `claude-fable-5-1` would work, and they work for all listed executors except Fable 5.2 and Mythos 5.2.

**Priya:** What do those two accept?

**Tom:** Only `claude-mythos-5-2` or `claude-fable-5-2`, the shortest list of any executor. Seen from the advisor side it reverses, because every listed executor accepts both of them.

**Priya:** Is there a catch if we make Opus 5.6 the advisor?

**Tom:** It's a Covered Model, so it needs 30-day data retention unless the organization qualifies for zero data retention, and the request fails otherwise. Opus 5.5 isn't one and advises the same executors.